**Q: Where does the peer data go while the S&P Global earnings preview skill is collecting it? I'd like to look at the raw numbers myself.**

During Phase 3 (Competitor Analysis), the earnings-preview-single skill in the S&P Global plugin (anthropics/financial-services repository) has Claude append raw data to CSV files in `/tmp/earnings-preview/` immediately after each tool call returns. There are four files: `prices.csv`, `peer-eps.csv`, `peer-market-caps.csv` and `consensus-eps.csv`. Their header rows, in that order, are:

```
ticker,date,close,source
ticker,period,diluted_eps,source
ticker,market_cap,retrieval_date,source
ticker,period,consensus_mean_eps,num_estimates,source
```

Prices get one row per ticker and date, diluted EPS one row per ticker and period, market caps one row per ticker, and consensus mean EPS one row per ticker and period.